A typo in a deploy file left a yacht-charter company's booking assistant blocked from Claude, with only one server's network still permitted. Two routes can repair a bad write to the IP allowlist.

First, a credential that can replace the list can send a corrected one through the Admin API (beta, header `anthropic-beta: admin-ip-allowlist-2026-10-22`) from an address still on it, which here is that server.

Second, the people who manage the allowlist, such as admins or owners, can use the settings page. While the allowlist is on, `enforcement.admin_access.type` in the response to `GET /v1/organizations/ip_allowlist` shows where they can open it. `any_address` means from anywhere, if the page is available to the organization; test that from outside the list before relying on it. `listed_addresses_only` means only from a listed address.

If neither route works, the company contacts Anthropic support at https://support.claude.com.